**Q: Once Zoom's full-page web client is initialized, what do I pass to join the meeting, and how can I find out who the current user is afterwards?**

In the Client View quick start for the Zoom Meeting SDK for Web, from the Zoom plugin's zoom-meeting-sdk-web skill, `ZoomMtg.join()` takes a `signature` from your auth endpoint, `meetingNumber`, `userName`, `passWord` (with a capital W), and `success` and `error` callbacks. After joining, `ZoomMtg.getAttendeeslist({})` and `ZoomMtg.getCurrentUser()` fetch meeting information, and the current user is at `res.result.currentUser`.

```javascript
ZoomMtg.join({
  signature: signature,
  meetingNumber: '1234567890',
  userName: 'User Name',
  passWord: 'meeting-password',
  success: (res) => {
    ZoomMtg.getAttendeeslist({});
    ZoomMtg.getCurrentUser({
      success: (res) => console.log('Current user:', res.result.currentUser)
    });
  },
  error: (err) => console.error('Join error:', err)
});
```